**Q: My CLAUDE.md lists a few basic commands and nothing about workflow. That's full marks for commands in the claude-md-improver audit, isn't it?**

No, basic commands with no workflow earn 10 of 20 points. The Commands/Workflows criterion in the rubric of the claude-md-improver skill (CLAUDE.md Management plugin, anthropics/claude-plugins-official) reserves the full 20 points for a file that documents all essential commands with context. That means build, test, lint and deploy commands are present, the development workflow is clear and common operations are documented.

The lower levels are:

- **15 points:** most commands are present, with some context missing.
- **10 points:** only basic commands appear, with no workflow.
- **5 points:** few commands appear and many are missing.
- **0 points:** no commands are documented.